After linking a customer's payment to an invoice, a freelance bookkeeper realizes that he picked the wrong number from the list. The transaction belongs to a different invoice, and he asks whether the link can be taken back.

It can. Among its verified TRES operations, the `tres-invoice-bill-matching` skill in the TRES Finance plugin for Claude Code lists the `manualUnmatchSubtransactions` mutation, whose purpose is to undo a match. A match is the link that the `matchApAr` mutation creates between a ledger sub-transaction and an ERP invoice or bill.

The undo runs on the user's request, so the bookkeeper has to ask for it. Because it is a mutation, the skill's general rule also applies: Claude is told never to run a mutation without an explicit "yes" from the user.